A release pipeline for a mobile game waits on an agent that drafts patch notes. The step has ten minutes, after which the pipeline should move on. The developer polls the Claude Managed Agents session's events with her own Python HTTP loop and needs a limit on real elapsed time.

The timeouts in `requests` (`timeout=(5, 60)`) and `httpx` (`httpx.Timeout(120)`) won't provide it, since they reset on every byte received. A hard wall-clock deadline comes from one of two techniques. The first is to track `time.monotonic()` at the loop level and exit explicitly once the deadline passes. The second is to wrap the work with `asyncio.wait_for()`:

```python
import asyncio

# poll_until_done is your own async polling loop
await asyncio.wait_for(poll_until_done(), timeout=600)
```

For the polling itself, the Python SDK's `client.beta.sessions.events.list` is preferred over raw HTTP calls.